The `confirm` callback in the Anthropic Python SDK's beta computer toolset (`computer_toolset_20260801`) is asked before each desktop action runs, and typing is one of the main things it should gate. When a terminal, a run dialog or a launcher has focus, whatever the model types runs as a command. Ask a person about `type`, `key` and `hold_key` calls, and also about clicks, scrolls and drags whose `text` can press keys.